Before wiring up a "Generate file" menu in a grant-writing app for nonprofits, a developer wants to ask the Claude API directly which ready-made document abilities Anthropic offers, instead of guessing at their identifiers.

The Skills API answers that question. Agent Skills extend Claude with specialized expertise, and the list call filtered to `source="anthropic"` returns the ones that Anthropic manages. In the Python SDK, with `client` already set up earlier in the script:

```python
skills = client.skills.list(source="anthropic")

for skill in skills.data:
    print(f"{skill.id}: {skill.display_name}")
```

The Skills live in `skills.data`. Each one exposes an `id` and a `display_name`, and the loop prints both. The output shows four Skills: `pptx`, `xlsx`, `docx` and `pdf`, which are the PowerPoint, Excel, Word and PDF Skills.